**What files does Claude hand back for a print job?**

*I work with a print shop regularly and want to know what the output looks like before I try Claude for a card and flyer.*

Claude Academy's "Create brand assets" example shows three deliverables for a coffee shop:

1. A print-ready business card PDF, 3.5" × 2", with 1/8" bleeds and crop marks.
2. A high-resolution QR code as a PNG.
3. A print-ready flyer PDF, 18" × 24", in CMYK color at 300 DPI.

The user in that example stated the dimensions and asked for bleeds and crop marks on the card, so put your own print requirements in the prompt too.